**Delete project document (Claude Compliance API)**

Delete project document is an endpoint in the Compliance API, which is part of the Claude API. It removes one project document for compliance purposes. The operation is a hard delete, meaning that the document is removed permanently. A caller identifies the target document by its ID and sends `DELETE /v1/compliance/apps/projects/documents/{document_id}`. Because the removal is permanent, the ID should be checked before the request goes out.